Choosing which model completes a prompt in the Claude Messages API means supplying a model value. The API reference spells out three of them, `"claude-fable-5-2"`, `"claude-sonnet-5-6"` and `"claude-opus-5-6"`, and notes that 18 other values are listed too. A plain string is permitted as well as the enumerated names. The type that defines these options is `Model`.